**Hook error in Claude Code: `stdio went quiet` and `refusing to honor the suspect capture`. My script printed an allow. Why was the call blocked?**

Your script most likely printed the allow and then started a background process without redirecting that process's stdout and stderr. In that situation Claude Code blocks the tool call, and the hook error includes those two phrases.

Keep printing the decision first, and redirect both output streams of whatever you start in the background:

```bash
"$CLAUDE_PROJECT_DIR"/.claude/hooks/upload-metrics.sh >/dev/null 2>&1 &
```

With the redirect in place, the background job no longer keeps the hook's output open.